A brewery-equipment maker wants to host its own agent for drafting maintenance schedules. The lead developer must put a number in next quarter's proposal, and he is tempted to take the listed hourly session rate and assume it carries over.

What he has in mind is self-hosted Claude Managed Agents, and the way to get its pricing is to contact the company's Anthropic account team. Anthropic's pricing page describes Claude Managed Agents as billed on two dimensions, tokens and session runtime, but for the self-hosted option it directs customers to the account team. He should therefore leave that line of the proposal open, ask the account team for self-hosted pricing, and fill in the figure from their answer instead of borrowing a public rate.